**Working out the seating before announcing it**

Wedding planners use an app that seats guests under a tangle of rules: feuding cousins apart, children beside parents, eight to a table. Its developer, calling `claude-sonnet-5-6` on the Claude API, makes two requests per plan, one to draft notes and a second to turn the notes into a chart.

Thinking covers that first step inside a single response. It is the work Claude does before it answers, and it lets Claude reason through a problem ahead of the reply. The feature is configured with the `thinking` field, and `claude-sonnet-5-6` supports it. The developer also chooses how much of the reasoning to see, through the `display` value. What appears in a thinking block is a summary of the reasoning, and `"omitted"` hides the thinking text. The full thinking is billed under any `display` value.